Marisol runs communications for a small architecture firm. She has a twelve-page whitepaper on passive cooling and wants it to appear on social media, in the client newsletter and as notes for a radio interview. Her habit is to open a blank document for each one and write from scratch.

Claude on Claude.ai fits this job. It can take one piece of content, such as a blog post, whitepaper or presentation, and reshape it into several formats suited to different platforms and audiences. Marisol gives Claude the whitepaper and asks for each version. The work is divided: she brings the core ideas and the strategic thinking, and Claude adjusts format and tone for each channel, for instance brevity for email subject lines and a conversational style for audio. The firm's core message and brand voice stay consistent throughout.